**Planning questions before adopting Claude's text editor tool**

**Do we have to design the tool's parameters?** No. The text editor tool, which lets Claude view, create and edit text files through the Messages API, takes no developer-supplied input schema. Claude's model already contains the schema, and developers cannot alter it.

**What do we build, then?** The execution side, in four parts. The first is a set of helper functions for reading, writing and modifying files. The second is a handler that looks at the command type in each tool call (`view`, `str_replace`, `create` or `insert`) and runs the right operation. Security measures make up the third part. The fourth is code that pulls tool calls out of Claude's responses and handles them.

**Why is security a separate part?** The tool has access to the local filesystem, and the protections come from your implementation. File paths need validation to block directory traversal, operations need permissions checks, and errors need graceful handling.

**Is checking the path enough?** Every input in a tool call should be validated, not only `path`, so that files are not changed in unintended ways.

**What if an edit turns out to be wrong?** Restore from a backup. Create one before making changes, and never allow edits to important files without one. The helper functions from the first part are a natural home for this.

**What extra rule applies to `str_replace`?** The text being replaced should be found at one location only. Confirming a unique match before writing avoids edits to lines that were not the target.